The author of an open-source chat library tidies requests before sending them to the Claude API: any system message found among the turns gets lifted into the request's main system prompt. A user building a warehouse-dispatch agent reports that adding a mid-shift notice ruins all of Claude's earlier reasoning.

The tidying step is responsible. Under preserved thinking, a `thinking` block sent back from an earlier turn stays valid only while the conversation before it is unchanged. Moving a `role: "system"` message into the top-level `system` field invalidates every thinking block in the conversation.

A library, proxy or gateway should leave such a message at the position where the caller placed it. A mid-conversation `role: "system"` message that stays in place and is replayed verbatim does not trouble the check, so the fix is to delete the lifting step.